**Q: Can Claude run recurring jobs on Fullstory data, or is it only one question at a time? I thought I'd read it could be scheduled.**

You read correctly. The Fullstory connector's listing on the Claude marketplace says you can give Claude a standing job as a scheduled task, and the reason it gives is that every answer links to the proof. It suggests three such jobs: silent-failure watch, bug scoping and opportunity engine. Silent-failure watch checks key flows for frustration without a logged error, bug scoping investigates the session behind a new ticket, and opportunity engine compares converters with drop-offs to rank fixes.